Faulty logic or a bad assumption can sit behind a conclusion from Claude that does not seem right, such as an odd assessment of integration risks in an acquisition. To look for the flaw, use thinking with `display: "summarized"` and go through the summarized reasoning held in the `thinking` blocks. Inspecting a questionable answer this way is called chain-of-thought verification, one of four advanced techniques for minimizing hallucinations (factually wrong or context-contradicting output), none of which removes them entirely.